Owen, a database administrator at a community college, is writing sample reasoning for a prompt that has Claude think in steps before producing SQL. He is stuck on what the steps should say, and his drafts read like "understand the question, then write the query."

The chain-of-thought examples in the Claude Cookbook guide "Text to SQL with Claude" (September 23, 2024) are more concrete. Their numbered `<thought_process>` steps cover which tables to use, how to join them, which filter to apply, and which columns or aggregate to return. For "List all employees in the HR department.":

```
1. We need to join the employees and departments tables.
2. We'll match employees.department_id with departments.id.
3. We'll filter for the HR department.
4. We only need to return the employee names.
```

The second example, on the average salary of employees hired in 2022, uses only `employees`, filters by hire year and averages the `salary` column.